Signing in to other apps with Claude is a beta feature that lets a person use their Claude account to sign in to a different app. On Claude Team plans, users can sign in this way on an app's site. Enterprise plans have a limit: users can't sign up for an app while they connect it to Claude.